The Claude Enterprise security center shows more than security controls. Beside the controls, it presents adoption and activity figures on how members use Claude. It also covers roles and connectors, showing what each of the organization's custom roles allows across connectors and Claude features. Custom roles apply only to members whose role type is Custom.